# Rule-based triage in the email-agent demo

Among the TypeScript action templates of the email-agent demo (anthropics/claude-agent-sdk-demos repository) is "Label Urgent Customer Support Emails". An action template pairs a `config` with a `handler` that runs when the user clicks the action in chat. This one has the id `label_urgent_customer_support` and lives in `agent/custom_scripts/actions/label-urgent-customer-support.ts`. It finds support emails that contain urgent keywords or come from VIP customers and labels them. Its single parameter, the number `hoursBack`, is optional and defaults to 24.

No AI call is involved in deciding what counts as urgent. Two hard-coded lists do the work, and a match on either one is enough.

```typescript
const vipDomains = ["@bigclient.com", "@enterprise.com", "@fortune500.com"];

const urgentKeywords = [
  "urgent", "asap", "critical", "emergency", "down",
  "not working", "broken", "immediately", "production issue",
  "security breach", "data loss"
];

const urgentEmails = emails.filter(email => {
  const isVIP = vipDomains.some(domain => email.from_address.includes(domain));
  const text = `${email.subject} ${email.body_text}`.toLowerCase();
  const hasUrgentKeyword = urgentKeywords.some(keyword => text.includes(keyword));
  return isVIP || hasUrgentKeyword;
});
```

A message from a VIP domain is therefore urgent whatever it says. Keywords are tested as substrings of the lowercased subject and body, so capitalization does not matter and a longer word can trigger a match: "download" contains "down".

Every email that passes the filter gets two marks, one email at a time. The label comes first and the star second, and both calls take the message's `message_id`.

```typescript
for (const email of urgentEmails) {
  await context.addLabel(email.message_id, "URGENT");
  await context.starEmail(email.message_id);
}
```